Mei publishes a Claude Code plugin for her design agency. Colleagues complained that it showed as missing right after she released it, or needed a reload once installed. She also wants to catch naming problems before shipping.

Claude Code 2.1.221 addressed these points. `/plugin install` now refreshes a stale marketplace catalog and retries before reporting a plugin not found. Plugins installed from `/plugin` activate immediately when that is safe, instead of always requiring `/reload-plugins`.

On the author's side, plugins accept `"."` as a `skills` path. Before a release, Mei runs:

```
claude plugin validate
```

Since 2.1.221, this command warns when a marketplace or plugin name would be rejected by Claude Desktop's managed marketplace sync.